A student leaving a civil rights clinic worries that her successor will miss something important, such as the trust she built with the client. She wants to know what the transfer note will cover.

In the legal-clinic plugin (Claude for Law School Clinics) of Anthropic's claude-for-legal GitHub repository, `/legal-clinic:semester-handoff` produces a handoff memo per active case. Each memo contains:

- a case summary (facts, practice area, current posture)
- the outgoing student's name and the relationship built with the client, if relevant
- pending deadlines
- open issues or decisions pending
- communications history
- documents drafted or filed to date, as pointers to case files
- what the incoming student needs to know or do first
- the professor's flags for the incoming student, if any

Her relationship with the client therefore has a place in the memo, next to her name.